**Q: Got an example prompt for a design doc in Claude Cowork?**

Here is one for a pipeline migration, run with Claude pointed at a folder that holds your RFC template and notes:

```
Write a design doc for moving our event pipeline from batch to streaming. Look up prior art and architecture constraints, then draft the proposal in our RFC template: problem, goals and non-goals, two or three approaches with trade-offs, the recommendation, and open questions. I'll fill in the parts only I know.
```

Swap the first sentence for your own change. The rest asks for research first, lists the parts of the proposal, and reserves some content for you. It works whether or not the Engineering plugin's /system-design skill is available.